**Looking back at last spring**

Priya is preparing a year-end summary for her transit authority and needs March's Claude usage. It is now November, and the longest window she can pick under the **Usage** divider of the **Analytics** page is **90 days**, which stops well short of March.

In the Claude government organization admin portal, older usage is available on the **Breakdown** tab of the same page. This beta tab can show days more than 90 days back, with usage and estimated spend by member, product, or model.

One limit shapes her work: each range can cover at most 31 days. For March, Priya sets **First day** to March 1 and **Last day** to March 31, chooses her grouping and sorting, and clicks **Apply**. To cover the whole spring, she repeats this for April and May as separate ranges.